After the research is done, a user can either move on to full protocol generation or leave and read the saved summary. Continuing begins at Step 2 and covers steps 2-5, while exiting shows "✓ Research summary saved. Restart the skill anytime to continue with protocol generation." To inform that decision, the completion message first states how many similar trials were found, which pathway is recommended, how many FDA guidance documents were identified and which study design is recommended. This is how Research Only mode closes in the clinical-trial-protocol skill of Anthropic's anthropics/healthcare repository on GitHub.